# Upgrade checklist: old expectations and Claude Code 2.1.361

Each item pairs an assumption with what Claude Code 2.1.361 (January 6, 2027) changed.

- **"Claude pushes with my `push.default=upstream` setting."** Claude's `git push` switched to `push.default=simple` in that case, which keeps a branch that tracks `main` from landing there by accident. Name `main` in your request when you want it updated.

- **"A flagged message gets retried on the same model first."** In most cases Claude Code began moving straight to the fallback model when a safeguard flags a message. If there is no fallback model, the turn ends.

- **"Stopping a background agent means starting over."** A running agent stopped with `x`, Ctrl+X Ctrl+K or a task's Stop button became resumable by Claude once you send another message.

- **"My skill is too large to save to my Claude account."** Saving from `/skills` had been capped at 200 files and 30 MB. The new caps were 2,000 files and 100 MB unpacked.

- **"A command from an added folder runs under its plain name."** When the name of such a skill or command looks like an MCP prompt's name, it was changed to run as `<folder>:<name>`.

- **"The context usage indicator in VS Code is not there at the start."** In the new look it began showing from the first reply. Set `claudeCode.contextUsageThreshold` to 50 for the previous behavior.